**Why did Jeff Rubin of Syracuse University ban the phrase "I don't know" at home?**

Because he believes today's generation has access to much more than any previous one. In Anthropic's customer Q&A about Syracuse University's rollout of Claude, Rubin, the university's Senior Vice President and Chief Digital Officer, recalled growing up in the late 1970s and '80s with an encyclopedia. It was the boundary of what one could know "about an aardvark or anything else." Google and Wikipedia came later, and now AI. Rubin said he no longer allows the words "I don't know" in his household, adding, "There's no reason not to know."